Quran.ai, a Claude marketplace plugin, offers what its listing calls "deep Quranic language analysis." Four areas are named under that phrase: grammar, root morphology (how words are formed from their Arabic roots), word-by-word meaning, and concordance (an index of the places where a word occurs). The listing places this analysis alongside Arabic text, translations and tafsir, or commentary, as material that grounds the plugin's responses.